**Can I turn thinking off on Claude Opus 5.6?**

*We send `thinking: { type: "disabled" }` through the Claude API TypeScript SDK for simple calls. On `claude-opus-5-6` it gets a 400. Will lowering the effort make it accept the setting?*

No. Thinking is always on for Claude Opus 5.6, Claude Sonnet 5.6 and Claude Opus 5.5. These three models reject `{ type: "disabled" }` with a 400 at every effort level, and they also return a 400 for a thinking budget (`budget_tokens`).

You have two valid choices, and they are equivalent: leave the `thinking` field out, or send `thinking: { type: "adaptive" }`. Both run adaptive thinking. To change how deeply the model thinks, set `output_config.effort`, for example `output_config: { effort: "low" }`.